Usage credit purchases on paid Claude plans (Pro, Max, and Ultra) are non-refundable. Canceling the subscription doesn't trigger a refund, and neither does deleting the account. Credits that have already been used are never refunded. Exceptions apply where local law requires them or in cases of fraud. Credits bought directly from Anthropic are also refunded in a few specific account changes, such as upgrading to Team in place.